A podcast-transcript summarizer calls Claude on Amazon Bedrock (`bedrock-runtime`) with an older Anthropic SDK that the team can't upgrade yet. Requests meant to be credited to individual podcast networks end up unattributed.

Attribution relies on a user profile ID, which identifies the end customer. Amazon Bedrock reads it from a top-level `user_profile_id` body field and ignores the `anthropic-user-profile-id` header. An earlier SDK version leaves the request unattributed unless the developer adds that field. The option for doing so is `extra_body`, with these equivalents:

| SDK | Option |
|---|---|
| Ruby | `request_options: {extra_body: {...}}` |
| TypeScript | `body` |
| PHP | `extraBodyParams` |
| Java | `.putAdditionalBodyProperty()` |
| Go | `option.WithJSONSet()` |
| C# | `MessageCreateParams.FromRawUnchecked()` |
| Rust | `.extra_field()` |

In TypeScript and C#, the option replaces the whole body, so every request field has to be included. Leave the ID out of requests for Claude Opus 4.1, where it can cause a `400`.